A backend engineer at a logistics startup is building software in which several AI agents cooperate to answer questions about shipment data. He is stuck on three things: how to divide the work among agents, how large or narrow each tool should be, and how to tell whether a change made the answers better.

A recorded Code with Claude session from Omni addresses the same three topics. In it, Chris Merrick, Omni's cofounder and CTO, showed how Omni architects its multi-agent system, how it designs and sizes its tools, and how it evaluates effectiveness. The talk is relevant to him because Omni's system is also built for analytics, and Omni describes it as an agentic harness tailored for and powered by Claude models. To see Merrick's approach, he can open the session's page on claude.com and use the "Watch recording" link there.